The command-development skill in Anthropic's plugin-dev toolkit advises beginning a Claude Code slash command's frontmatter, the YAML block at the top of the file, with `description` alone. Further fields such as `allowed-tools` are added as the need arises, and arguments are documented with `argument-hint`. A minimal start looks like this:

```markdown
---
description: Review code for issues
---
```